**Interrupted replies and overlarge messages both come back empty**

An assistant reply that was cut short by a disconnect and a message that is too big both appear without content in a Claude Enterprise local session transcript, typed `content_unavailable` by the Compliance API. The reason tells them apart. A single message beyond the per-message size bound stays in the transcript with `content` empty and is labeled `oversize`. A response that never finished because the client canceled or dropped the connection omits whatever had already streamed, can only be an assistant turn, and is labeled `client_aborted`.